A clinic student who needs U.S. court opinions or PACER dockets can get them in the Claude for Law School Clinics plugin through CourtListener, which provides Free Law Project's collection of both. Searching primary law, looking up a citation or verifying quoted language is covered by a second connector, Descrybe. These two services make up the legal research connectors of the plugin, which Anthropic publishes as `legal-clinic` in its claude-for-legal GitHub repository.